The registered objective of an eval-driven search on a Claude-powered app is exactly what the optimizer will optimize. In one measured search, a quality-only hillclimb raised cost per deliverable by 75%. When the goal is cost subject to quality, the three adoption gates are the objective: quality band (held-out score within a named band of the incumbent), cost margin (strictly cheaper beyond a registered margin), and mechanism (the predicted mechanism appears in the measurements). They should be written into the plan sign-off.